All traffic from a retail-forecasting assistant currently flows through one Claude workspace. Store planners ask it open-ended questions. Of thirty chains, twenty-four qualified to have safety data kept in the vendor's bucket and six did not. The developer hoped to toggle the behavior per request.

Enterprise Frontier Safeguards (EFS), in beta for customer traffic on select models, applies to every request in a workspace that has it on. Customers who aren't eligible don't get EFS through the vendor, so their requests can't share that workspace.

The fix is a second workspace with EFS off. The six ineligible chains send their requests through it. The twenty-four approved chains can share the workspace with EFS on, because one workspace can carry many customers' requests. Each of those requests carries the ID of a user profile, the API record that lets Anthropic tell one customer's requests apart from another's.